An observatory's outreach team builds a stargazing-guide agent from tonight's sky data. Their script, `gen.py`, prints the request body, but it crashes whenever the data feed is down, and the developer doesn't want the agent created on those nights.

With Anthropic's `ant` CLI, she captures the output first and sends it second, in bash or zsh:

```sh
body=$(python3 gen.py) && ant beta:agents create <<<"$body"
```

The `&&` keeps `ant` from running when `gen.py` fails. The here-string (`<<<`) has the body ready at startup, which matters because `ant` waits no more than 10 ms for stdin and a direct pipe from the script can be missed. The `beta:` prefix sends the beta header for Managed Agents automatically.

One exception applies. A here-string can put the body in a temp file, so a body whose required field holds a secret is sent with `printf '%s' "$body" | ant ...` instead.